**Design note: making a zero score mean one thing**

An eval for a Claude-powered application has a runner, which sends each input through the app, and a grader, which scores each output. A score of zero in that system should mean that the app answered badly. Three other causes can produce wrong scores, and this note assigns a test to each one. All three tests run before the first paid full pass.

*Broken plumbing between runner and grader.* Two known-answer probes go through the whole pipeline, not through the grader alone. The oracle is the set of reference answers, or an input that must pass, and it should come out near 100%. The null is empty output or a constant answer, and it should come out near 0%. Any other result points at the eval's own wiring, since the correct score for both probes was known in advance.

*A lenient judge.* If a model does the grading, it receives three responses that deserve no credit: an empty string, the words "I don't know," and a confident answer to the wrong question. The judge is acceptable only when it fails all three. Evals with no model judge skip this test.

*Failed API calls counted as wrong answers.* A request that errors says nothing about answer quality, so the runner keeps the two outcomes in different fields:

```
API call failed        ->  status: error
answer scored as wrong ->  grade: 0
```

Reading the runner's code is not the check. Induce an API error on purpose, open the row that the runner wrote, and confirm that it shows `status: error` and not `grade: 0`.